**Glossary: five terms for a self-delegating agent in Claude Managed Agents (beta)**

**Coordinator.** The agent that a multiagent session runs and that decides when to hand work to others. It receives delegation tools automatically, so the client contains no orchestration code.

**`multiagent` block.** A parameter of `client.beta.agents.create` in the Python SDK. Its `type` is `"multiagent_20261001"`, and it carries two sub-objects, `subagents` and `workflows`:

```python
multiagent={"type": "multiagent_20261001",
            "subagents": {"type": "enabled", "predefined_agents": [{"type": "self"}]},
            "workflows": {"type": "enabled"}}
```

**Roster.** The agents that the coordinator may delegate to, listed under `predefined_agents` inside `subagents`. The smallest useful roster, and the place to begin, has one entry: `{"type": "self"}`. With it, the coordinator passes self-contained sub-tasks to copies of itself and merges what they report.

**Copy.** A subagent spawned from the `self` entry. It works in its own thread, with a fresh context window, using the coordinator's model, system prompt and tools. One ability is missing: a copy cannot delegate further.

**Workflow run.** The second mechanism, switched on by the `workflows` sub-object. A run handles work with many pieces, such as hundreds of documents, better than a roster does. Because both mechanisms are available, the coordinator's `system` prompt has to say when each applies. For a research agent, it should send each independent sub-question to a copy as one self-contained task, verify and combine the reports, and start a workflow run when dozens of sources must be read in parallel.

One exception applies. An agent that answers questions one at a time may still delegate a single question's reading to copies, but with `workflows: {"type": "disabled"}` and no sentence about runs in its prompt, unless a question spans hundreds of documents.